Two colleagues on an integrations team disagree about an abandoned idea for the Model Context Protocol (MCP). Farah says that the maintainers shot it down. Owen remembers that the person who wrote it pulled it back. They want to record the right version in their team wiki.

MCP distinguishes these two endings. Ideas for major protocol changes are filed as Specification Enhancement Proposals (SEPs), and a SEP with the status Withdrawn was withdrawn by its own author. A Rejected SEP, by contrast, was turned down by the Core Maintainers.

To decide, they open the proposal, which is reachable by number at `/seps/<number>`, and read its status. Withdrawn means that Owen is right, and the wiki entry should say that the author withdrew the SEP. Rejected would support Farah's account.